**Do I have to repeat my whole Claude effort sweep several times to get trustworthy numbers? That sounds expensive.**

No, repeat only the close calls. On a single run of a Claude API effort sweep, differences of a task or two in pass rate, or of cents in mean cost, are within noise. Suppose `low` trails clearly while `medium` and `high` sit one task apart: that run can't separate `medium` from `high`. The remedy is repeat trials at those two `output_config.effort` settings, the ones still in contention, while `low` needs no rerun. The extra trials cost money too, so estimate that cost and weigh it before running them.